**`CLAUDE_CODE_PROCESS_WRAPPER` and the `processWrapper` setting**

`CLAUDE_CODE_PROCESS_WRAPPER`, the environment variable that routes processes started from the Claude Code binary through a corporate launcher, has an equivalent setting named `processWrapper`. The variable works from Claude Code v2.1.208 and is ignored on Windows, while the setting requires v2.1.210 or later. If both are present, Claude Code uses the variable. The VS Code extension is a separate case: its launcher is configured through the extension's own `claudeProcessWrapper` setting.